**Finance wants a number: if we shrink the Voyage AI vectors behind our Claude assistant, how many times smaller do they get?**

Either 4x or 32x, depending on the format. The technique is quantization, which converts high-precision values into lower-precision ones, and you request it through Voyage AI's `output_dtype` parameter. Measured against 32-bit floats, 8-bit integers cut storage, memory and cost by a factor of 4, and 1-bit binary values cut them by a factor of 32.

For a 1024-dimension vector, the arithmetic is 4,096 bytes as floats, 1,024 bytes as 8-bit integers and 128 bytes as binary.

Quantization works only on Voyage AI models that support it, so confirm that yours accepts the data type you want. The default, `float`, still gives the highest retrieval accuracy.